**Our monitoring alerts whenever `list_cost` exceeds `max_list_cost` on a paused session. Should I file those as billing bugs?**

Don't file them; a small overshoot is expected behavior. In Claude Managed Agents (beta), `max_list_cost` is the session's spend cap and `list_cost` is its recorded spend at public list rates, both in cents. The cap is enforced between model requests, never in the middle of one. The request that carries the total past the cap was admitted while the session was still under it, and it runs to completion. A paused session therefore reads at or a fraction past its cap. For instance, a session capped at `"50"` (50 cents) can pause with a `list_cost` of `"53"`. Adjust the alert to tolerate that margin.